One of the agents at a veterinary clinic chain never seems to use a particular tool from a connected server. Before digging further, Luis, the chain's operations developer, wants to check whether that specific tool is turned on and how it is permitted to run.

The Anthropic Terraform provider (public beta) exposes this in its `anthropic_beta_agents` data source, which lists Claude Managed Agents. An MCP toolset, meaning the tools from one MCP server, has a list at `items.tools.mcp_toolset.configs`. Every entry in that list has three read-only attributes:

- `name` (String)
- `enabled` (Boolean)
- `permission_policy`, the permission policy for tool execution

Luis finds the toolset by its `mcp_server_name`, looks through `configs` for the entry whose `name` matches the tool, and reads `enabled`. He then opens that entry's `permission_policy`, whose nested attributes are `always_allow`, `always_ask` and `auto`.